Joel Hron, CTO of Thomson Reuters, takes a contrarian view on AI's return on investment. "If you try to optimize too much for the rate of return calculation, you miss the forest for the trees," he said in a July 2026 Anthropic article. He wants teams to feel the cultural and mindset shift before they tune for cost per task. Hron still tracks traditional engineering measures, such as DevOps Research and Assessment (DORA) and time from idea to production.